**Q: Before starting the compromise response for a Claude Enterprise MCP tunnel, what should I look for on the tunnel's page?**

**A:** Look for signs of a research preview tunnel: a **Beta** badge, a **Beta token**, or no **Connect tokens** section. With any of these, do the research preview tunnel response first, unless those steps are what sent you to the compromise response.

An organization that lacks access to MCP tunnels sees a **Tunnel token** where a banner or **Beta token** would otherwise appear. In that case, what you can do with the token picks your path:

- If its value can be shown, use the steps for "This is a beta tunnel."
- If rotating is the only option, use the steps for a **Beta token**.